Work that would be expensive to reverse calls for a more detailed request. Consider this Slack message to Claude:

```text
@Claude migrate the export config to the new schema. Hard rules: no behavior change, don't touch the billing module, and every old config key keeps working as an alias. Done means the full test suite passes, not only the export tests.
```

It states rules to respect, an area to leave alone and the check that verifies the job. In Claude Tag, detail written this way is called constraints. They guide Claude without blocking any specific action, so actions Claude must not take need enforcement outside the conversation.